**Programmatic access for MCP tunnels**

Programmatic access is the recommended way for a tunnel stack to authenticate to the Tunnels API. The tunnel stack is the software you run inside your network for MCP tunnels on Claude Platform (research preview). This mode relies on Workload Identity Federation, set up during tunnel creation. With it, the stack mints short-lived API tokens from your identity provider, fetches the tunnel token, and generates and registers a CA certificate automatically.